A rep asks Claude to push thirty leads into his CRM, and the work halts because his workspace does not permit that type of action. This is the behavior the Common Room plugin's contact-actions skill specifies: if the action category isn't allowed, Claude is told to stop. The fix belongs to a workspace admin, who can allow the category under Settings > OAuth clients > Allowed actions. The rep therefore needs to ask an admin to change that setting. When an action is allowed, the skill gives Claude another instruction at the same step. After looking at the available destinations, such as sequences, campaigns, call lists or a CRM, Claude is to recommend one destination and say why.